Lena, a freelance backend developer, wants Claude Code to stop sending usage metrics and error reports. She scrolls through the list of `settings.json` keys looking for an on/off switch and doesn't find one.

These switches are environment variables rather than ordinary settings keys. Claude Code has three of them for turning off usage metrics and error reports:

- `DISABLE_TELEMETRY`
- `DISABLE_ERROR_REPORTING`
- `CLAUDE_CODE_DISABLE_NONESSENTIAL_TRAFFIC`

There are two places to set them. One is the shell. The other is the `env` key of a Claude Code settings file, so Lena can still keep the choice in her user file, `~/.claude/settings.json`, by placing the variables inside `env` instead of at the top level. The documentation's Telemetry services page describes what each variable stops, which is worth checking before she picks among them.